A data analyst at a retail chain exported her colleagues' Claude Academy course progress and got exactly 20 rows, although hundreds of people had signed up. Her script read only the first response.

The Claude API's List Academy Enrollments endpoint, `GET /v1/organizations/academy/enrollments`, returns results in pages. A successful (200) response is a JSON object with two keys: `data`, an array of Academy Enrollment objects, and `next_page`, a token that is a string or null. To get the following page, she passes that token as the `page` query parameter:

```bash
curl "https://api.anthropic.com/v1/organizations/academy/enrollments?page=$NEXT_PAGE" \
    -H 'anthropic-version: 2026-10-21' \
    -H "Authorization: Bearer $ANTHROPIC_API_KEY"
```

Page size defaults to 20, and `limit` accepts 1 to 1000. The endpoint needs an Admin API key with the `read:academy` scope. It is limited to Claude Enterprise organizations, excluding Claude Platform (Claude Console) organizations and those with HIPAA readiness enabled.